A laboratory company bills Medicare in several states, and its operations lead suspects that the rules for one test differ by region. He also wants warning of pending changes, plus the codes that belong on the claim.

Three local coverage tools in the CMS Coverage connector for Claude address this. `search_lcds` finds Local Coverage Determinations (LCDs), the regional coverage policies of Medicare Administrative Contractors (MACs). `search_proposed_lcds` surfaces pending policy changes. `search_articles` finds detailed billing and coding guidance with CPT/HCPCS codes and ICD-10 requirements. With the connector active, he can ask Claude for the regional policy first, follow with "Are there any proposed LCDs for laboratory testing that I should review?", and finish with the billing article. All of this applies to Medicare Part B only, not to Part A or Part D.